"Same model, three different worlds: Japan, India, Australia" was billed at Code with Claude as a comparison among three builders, each of whom anchors a local Claude community. Anthropic's description said they would "compare ground truth from their scenes" on four questions: who is actually building, what is taking off in each region, what is still missing, and what should get built next.